# Three independent verdicts compared: osCommerce, CardDemo and JPetStore

After a build, the code-modernization plugin for Claude Code re-checks the work independently and gives each module a verdict of PROVEN, PARTLY PROVEN or NOT PROVEN. Its README records trials on public codebases, with counts to be read as typical, not exact.

| | osCommerce | AWS CardDemo | JPetStore |
| --- | --- | --- | --- |
| From | PHP 5, about 44,000 lines | COBOL, CICS, JCL | Java and JSP |
| To | Python and FastAPI | Java 21 | A REST API |
| Built | The product page | The monthly interest job | One scaffolded service |
| Verdict | PROVEN | NOT PROVEN | NOT PROVEN |

**osCommerce** yielded 97 rules (26 critical) and a six-phase plan. On the product page, 17,957 tests passed and 17,727 comparison cases were identical to the real PHP files. Two high-severity review findings were fixed: expired specials still being shown, and a page request holding a database write lock. The verification's 14 new inputs matched the PHP.

**CardDemo** had 35 rules (8 critical), a five-phase plan and 213 tests at the end. Five independent checks against the locally built COBOL program each caught something the tests had missed, including a blank field that halted the job, a non-numeric account key and a negative zero. Fifteen more inputs with malformed records in the last check exposed seven more differences.

**JPetStore** had two blockers designed out after architecture review: an order confirmation that could not be safely replayed, and cart updates lost under parallel requests. Still, 6 of 24 new comparisons with the old application differed. The run also revealed that the proof step counted skipped tests as covering a rule; it now flags five of the six critical rules as named only by tests that did not run.